`kind` decides how a `Metric` is formatted in a hillclimb eval report. A `Metric` is a grading criterion declared in the hillclimb/v2 `state.json`, and its type allows three values:

```ts
kind: "binary" | "float" | "judge"
```

With `"binary"`, the report shows a percentage and a count in the form n/N. With `"float"`, it shows mean±sd. A `"judge"` metric is a float score too, but each rep (each repeated run of an example) comes with an `explanation`.